**Python script dies with `KeyError: 'transparency_log_leaf_index'` on an older `anthropic_access` event. Malformed response?**

The response is fine. When an Access Transparency event has no leaf (no entry in your organization's transparency log, a beta feature), the Compliance API Activity Feed leaves the `transparency_log_leaf_index` key out of the JSON altogether. It does not send the key with a `null` value, so direct indexing fails on such events.

A robust verifier gives a missing key and a `null` value the same treatment. In Python, `dict.get` does that in one step, because it returns `None` for both:

```python
leaf_index = event.get("transparency_log_leaf_index")
if leaf_index is None:
    print("no leaf for", event["id"])
```

Compare against `None` explicitly. A truthiness test would misread index `0`, which the inclusion endpoint accepts as a position.